Tomasz sells packaging supplies, and several of his new prospects left only a name and an address, with no employer recorded. Looking those businesses up costs credits, and he wants that spending to be his decision.

The `call-list` skill in Anthropic's Small Business plugin leaves it to him. With Apollo or Clay connected, enrichment supplies company fit for leads that have no company on file. Enrichment is metered, so `lead-triage`, the scoring skill that `call-list` runs, asks once about the credit cost. Claude is told to pass that question through to the owner rather than answer it. If Tomasz declines, or if the lead-data connector is unreachable, company fit stays flat for those leads. The output must then say so instead of presenting the order as fit-ranked.